**The `confirm(call)` helper and `user.tool_confirmation` (Managed Agents, Python)**

`confirm(call)` answers a tool call that a Claude Managed Agents session has paused for approval. It awaits the developer's `approved_by_user` function, then delivers a `user.tool_confirmation` event through the beta `sessions.events.send` method. `tool_use_id` holds `call.id`, the ID of the tool-use event, and `result` is `"allow"` or `"deny"`. When nobody is watching the run, answer `deny`; never allow every paused call. The reference loop containing this helper needs Python 3.11+ and `anthropic` 2.19.0+.

```python
approved = await approved_by_user(call.name, call.input)
event = {
    "type": "user.tool_confirmation",
    "tool_use_id": call.id,
    "result": "allow" if approved else "deny",
}
await sessions.events.send(session.id, events=[event])
```